The verifiable component architecture shown in phase 3 of Anthropic's How We Claude Code workshop is defined by what each unit declares. Every unit declares three things: fixtures, invariants, and a machine-readable DOM contract. An agent, or CI (continuous integration), can observe that contract at runtime. The workshop demonstrates the pattern in a Vite + React todo app.